**Describing the helper agents a session can hand work to**

Priya is building an internal coding assistant with the TypeScript Agent SDK (`@anthropic-ai/claude-agent-sdk`). Her side panel lists the helper agents Claude can delegate to, and she has invented her own record format for them, with fields called `label` and `blurb`.

The SDK already has a type for this. `AgentInfo` describes an available subagent, meaning an agent that can be invoked via the Agent tool:

```typescript
type AgentInfo = {
  name: string;
  description: string;
  model?: string;
};
```

`name` is the agent type identifier, for example `"Explore"` or `"general-purpose"`. `description` says when to use that agent, so it suits the second line of each row in her panel. Both fields are required, and only `model` is optional. Priya can drop her own format and render each row from these fields:

```typescript
const row = (agent: AgentInfo) => `${agent.name}: ${agent.description}`;
```